**Our token-fetching code for the Claude API was written for Compute Engine. Will it need a rewrite for pods using GKE Workload Identity?**

No. After you bind the Kubernetes service account to a Google service account through GKE Workload Identity, the GKE metadata server hands back a Google-signed token like the one Compute Engine and Cloud Run provide. The fetch URL, the `email` claim, and the `https://accounts.google.com` issuer all stay the same:

```text
GET http://metadata.google.internal/computeMetadata/v1/instance/service-accounts/default/identity?audience=https://api.anthropic.com&format=full
Metadata-Flavor: Google
```

The Anthropic side of Workload Identity Federation is configured the same way as well: one Google issuer, and a federation rule matching `sub` and `email`. This doesn't apply to pods that use the cluster's own OIDC issuer, which is cluster-specific.